**Keeping earlier reasoning available for a follow-up**

A user asks an agent a question, gets a reply, and then sends a follow-up. The reasoning from the first turn doesn't have to be lost at that point, because a tool-using Claude agent can be built to retain it into the next turn. Anthropic shows this on Claude Platform with an inventory agent, described as an agent that thinks across tool calls.